# Memory stores in Claude Managed Agents

A memory store is an optional Claude Managed Agents object that holds content, called memories, which an agent can use across sessions. This passage follows the CMA API reference in Anthropic's launch-your-agent skill.

A store is created with `POST /v1/memory_stores`. The body has a `name` and a `description`, and the description is shown to the agent, so it should say what the store holds. Starting content is added with `POST /v1/memory_stores/$MEMSTORE_ID/memories`:

```json
{"path":"/context.md","content":"..."}
```

To give an agent the store, list it in the `resources` array of a session or a deployment:

```json
"resources":[{"type":"memory_store","memory_store_id":"memstore_...","access":"read_write","instructions":"..."}]
```

The store is mounted under `/mnt/memory/<store-name-slug>/`, and the resource's `mount_path` gives the exact path.

Access defaults to `read_write`, which lets the agent update the store from run to run and is the usual choice for state that accumulates. The `read_only` setting is for reference material that the agent shouldn't modify, and only for that. Three limits apply: 100kB per memory, 10,000 memories per store and 8 stores per session.

The beta header needs care. According to the reference, the docs' memory-store examples now send `anthropic-beta: agent-memory-2026-07-22` on `/v1/memory_stores` calls instead of `managed-agents-2026-04-01`. The SDKs and the `ant` CLI choose the value automatically. If a raw call is rejected on its beta header, swap that one value for that call and do not append, because a call carrying both values gets a 400. Attaching a store is a session call, so it keeps `managed-agents-2026-04-01`.